**Many rough questions or a few polished ones**

Someone building a test set for Claude may face a choice between writing a handful of excellent questions and gathering a much larger number of less refined ones. Generally, the larger and rougher set is the one to favor over a very small, high-quality set. This preference for higher volume is among the guiding tips in "Building evals", a Claude Cookbook recipe published March 3, 2024.